A developer at a ride-sharing company is writing chat alerts that explain why a security sign-off stopped counting. His draft says "expired" every time, which confuses admins who just fixed the setting.

The security posture endpoint of the Claude Compliance API (`GET /v1/compliance/organizations/{organization_id}/security_posture`) gives the reason in the `state` of each control's `attestation`, the recorded sign-off. Three values mean it is not in effect:

- `review_due`: the end date has come.
- `setting_changed`: the check fails on a different value from the one whose risk was accepted, or the accepted risk was already recorded as ended.
- `check_passing`: the check passes, leaving no risk to accept.

Each deserves its own message. Only one value is returned when several reasons apply, in the order `check_passing`, `setting_changed`, `review_due`. An attestation past its end date on a control that now passes therefore reports `check_passing`.